**Account creation during connector setup in Claude**

A person without an account in an application may still want its connector, after seeing it suggested in a chat or listed in the Connectors Directory. That person can create the account in the course of adding the connector. In either place, a dialog box appears and offers **Continue with Claude**. This capability is sign-up from a connector, part of the beta for signing in with Claude.